A freshly saved Inference hooks endpoint in a Claude Enterprise organization fails open: when the AI security server is unreachable or too slow, the request goes on to the model uninspected. The server initially has 5,000ms to return a prompt verdict. Those starting values are **Allow the request** in the **Mode** dropdown and the default of **Prompt verdict timeout (ms)**. Picking another option in the dropdown saves it with no further click. Typing a different timeout doesn't save it until you click **Save changes**.